`--use-anthropic-gh false` turned off a default that Claude Code 2.1.326 (November 16, 2026) introduced for self-hosted runners. By that default, Linux and macOS sessions with no `gh` got a built-in `gh api`. It went via Anthropic, and Anthropic added the session's GitHub sign-in if there was one. The opt-out is written as follows:

```
--use-anthropic-gh false
```